# Self-test: predicting what `tool_choice` allows

In the Claude Messages API, `tool_choice` controls whether Claude may, must or can't call a tool. The Java and PHP SDKs spell it `toolChoice`, and the C# and Go SDKs spell it `ToolChoice`. Unless a question says otherwise, the request goes to Claude Opus 5 with three tools: `get_order_info`, `send_email` and `create_invoice`.

**1. The request omits `tool_choice`. Which option applies?**
`auto`, because tools are present.

**2. A second request has neither tools nor `tool_choice`. Which option applies now?**
`none`, the default for a request without tools. Under `none`, Claude can't call tools.

**3. How many outcomes does `{"type": "auto"}` permit?**
Four: a call to `get_order_info`, to `send_email` or to `create_invoice`, or a plain response with no call.

**4. What does `{"type": "any"}` remove from that list?**
The plain response. Claude Opus 5 still selects the tool, but it has to call one of the three.

**5. What remains under `{"type": "tool", "name": "send_email"}`?**
Only `send_email`. The other two tools and the plain response are disallowed.

**6. Questions 4 and 5 are repeated on Claude Fable 5.1. What comes back?**
A 400 error in both cases. The `any` and `tool` types are forced tool use, and eight models refuse them regardless of thinking settings: Claude Fable 5.2 and 5.1, Claude Mythos 5.2 and 5.1, Claude Opus 5.6 and 5.5, and Claude Sonnet 5.6 and 5.5.

**7. On a model that accepts forced tool use, can thinking settings still cause an error?**
Yes. Forcing works with adaptive thinking but returns an error with manual extended thinking (`thinking: {type: "enabled"}`).